To build an internal status screen, a developer at a job board needs an inventory of all the large résumé-tagging and ad-rewriting runs that the team has sent to Claude. The first draft keeps a separate database table of submissions, and the second begins a hand-written routine for fetching page after page.

Neither is needed. The Message Batches API has a list endpoint that returns all Message Batches (groups of Messages requests processed asynchronously) in the Workspace. The endpoint paginates its results, and the SDK requests further pages as the loop needs them. In Python, a plain `for` loop is enough:

```python
import anthropic

client = anthropic.Anthropic()

for message_batch in client.messages.batches.list(limit=20):
    print(message_batch)
```

The loop continues past the first page without any paging code, so the status screen can render one row for each batch it yields.